# Code review: an MCP allowlist that developers could extend

An administrator wants Claude Code to load only the MCP server named `github` out of the servers users add, and submits this `managed-settings.json`:

```json
{
  "allowedMcpServers": [
    { "serverName": "github" }
  ]
}
```

**Comment 1: the list isn't locked.** `allowedMcpServers` is valid in user, project, local and managed settings, and for servers users add, Claude Code merges the entries from all of those files into a single allowlist. A developer could widen this policy by adding an entry to `~/.claude/settings.json`. Deploy `allowManagedMcpServersOnly` next to it:

```json
{
  "allowManagedMcpServersOnly": true,
  "allowedMcpServers": [
    { "serverName": "github" }
  ]
}
```

That Boolean belongs in managed settings only. At `true`, Claude Code reads the allowlist from managed settings alone and disregards user, project and local allowlists. Its default, `false`, is what produces the merge.

**Comment 2: set expectations about what the lock does.** Developers remain able to add their own MCP servers, but only those matching the managed allowlist load. They also keep the ability to block servers through `deniedMcpServers` entries in their user settings.

**Comment 3: be careful when editing the array later.** Deleting the `github` entry and leaving `"allowedMcpServers": []` doesn't restore the default. An empty merged allowlist blocks every server users add. The default is an unset key, in which case `deniedMcpServers` and other MCP restrictions determine what gets blocked.